The migration guides and the data retention requirements are two things to check before adopting Claude Opus 5.6, Claude Fable 5.2, or Claude Mythos 5.2. The migration guides give the breaking changes for the target model and should be consulted before existing code is moved to it. The data retention requirements matter to organizations that have a zero data retention (ZDR) arrangement, which should review them for the specific model before using it on Claude Platform.